**A furniture shop splits its to-do list**

An online furniture retailer has a backlog: write product descriptions from photos, analyze return data, patch small storefront bugs, answer shoppers live, and process a huge nightly feed of supplier listings. The developer wants to know which Claude model to try for which item.

Claude Sonnet 5.6 offers speed and capability for well-scoped work. Its example use cases are bug fixes, targeted code generation, data analysis, content creation, visual understanding and agentic tool use. Descriptions, return analysis and patches belong here.

Claude Haiku 5.5 is the starting choice for the lowest latency and price. Its example use cases are real-time applications, high-volume intelligent processing, subagent tasks (pieces of work handed down by another agent) and cost-sensitive deployments needing strong reasoning. Live shopper chat and the supplier feed belong here.